Elena types in both Russian and English all day. While filling in her bookkeeping plugin's manifest, she wrote her studio's name with a Cyrillic "а" among Latin letters, and she pasted the display name from a chat message that carried a hidden character. The text looks normal on screen, yet validation blocks her submission.

The Claude plugin directory requires `displayName` and `author.name` in `plugin.json` to be written in one writing system, without look-alike letters or invisible characters. The result is **Blocking**, so she can't submit until it is fixed. This finding has no title, and the developer portal's report states the rule in words instead.

Elena deletes both values, retypes each by hand in a single writing system, pushes the commit, and selects **Re-validate** on the **Source** step.